**A Claude Desktop SSH session to an approved box fails with the error below. What do I fix?**

```text
SSH host "bastion.example.com" is not allowed by your organization's managed settings. It is a jump host on the way to "devbox".
```

A jump host on the route is missing from your allowlist. On Claude Desktop v3.1623.0 or later, the `SSH host` in the error details is the hostname to add, here `bastion.example.com`. Add it to `sshHostAllowlist` in every managed source where you set a list, then have users quit and reopen Desktop. If several jump hosts are missing, the error names one at a time.

Users can also start sessions on any host that you list. These steps cover Claude account sign-ins.